# Decision guide: where to run an MCP task that asks questions

An MCP task is a long job that an MCP server runs on its own while Claude Code tracks its status. Some tasks stop to ask you for input, and whether you can reply depends on where the session runs.

**Local desktop app session with a claude.ai connector.** Reply on the card that appears. If the session has no way to show the question, the app asks the connector's server to cancel the task.

**VS Code, or the desktop app with any other kind of server.** Choose a terminal session instead. Claude Code asks the server to cancel the task when you decline or when no form or prompt opens, unless you have set an `Elicitation` hook that accepts the request. Two cases let you answer without a terminal:

- In VS Code, a form can open on Claude Code v2.1.346 or later.
- In the desktop app, a prompt can open if the question arrives while Claude is still replying to your message.

**Cloud session or claude.ai chat.** Select **Allow** if a permission prompt appears, and fill in the form that opens. A denied prompt, or a form that closes before you answer, leaves the task waiting. Ask Claude to show the question again.

**Places with no way to answer.** These are the **Cowork** option, Claude Code's cloud scheduled tasks, and recurring work that you schedule from a chat or from Cowork.

**After a cancellation.** When Claude reports, in those places or in any other session or chat, that the question cancelled the MCP task, start the task again from an interactive terminal session.